**Where code can step into a Claude Code session**

A Claude Code session starts, takes in prompts, calls tools and eventually ends its turn. At each of those moments, a developer can attach deterministic code, called a hook, that steps into the agentic loop. The attachment points are named hook events, and there are around 30 of them. Knowing all of them isn't necessary, since a few come up repeatedly. Anyone looking for the complete list can find each event in the Claude Code hooks reference.